Adding, changing or removing a request header on an Anthropic OpenTelemetry destination takes two edits in Terraform, since Terraform never stores the header values and cannot tell when they differ. The first edit is to the `headers_wo` map. The second is to a version number, whose value is arbitrary and never goes to the API. When that number changes, the Anthropic Terraform provider sends all configured headers in place and removes any that are not configured. On `anthropic_beta_telemetry_destination`, the number is the `headers_wo_version` argument.